**Q: Is it true the thumbnail links Canva returns from autofill go dead quickly? I was going to paste them into chat as markdown images.**

It's true, according to the gotchas file of the canva-creator skill in Anthropic's small-business plugin. Canva's autofill response returns short-lived, authenticated CDN URLs from `design.canva.ai`, and they expire within minutes. An embed like this one will already be broken by the time the message is shown:

```
![Hero 1](https://design.canva.ai/xxx)
```

The reader sees a gray "Show Image" placeholder instead of the design. The skill tells Claude never to re-embed `design.canva.ai` URLs. One alternative it gives is exporting the design via `POST /exports` and embedding the permanent export URL.